Sprint planning at an animation studio runs in two-week cycles, and the producer asks the tools developer for Claude caps that refill every sprint, at midnight in Vancouver.

The Spend Limits API for Claude Enterprise organizations does not offer that window. Its `period` field is the recurring window over which a spend limit is enforced and spend resets, and the only supported value is `monthly`. Monthly spend resets at 00:00 UTC on the first of each calendar month, so the studio's tool should convert that UTC moment when showing a local time. A spend limit is identified by its `(scope, period)` pair, where the scope says whom it covers, for example `{"type": "user", "user_id": "user_01AbCdEfGh"}`. The tool should key its records on both values. It should also treat `period` as an open set, so that an unfamiliar value does not break its parser.